A marathon coaching app loses track of each runner as soon as a chat closes. Claude learns on Sunday that a runner's knee is sore, and by Wednesday it is suggesting hill sprints. The developer goes looking for a place on Anthropic's side where such notes would be kept.

The Claude API's answer for saving context across sessions is the memory tool, and it comes with no hosted storage. Memory is a client-side tool, meaning that Anthropic defines it and the developer's own harness (the code that handles Claude's tool calls) executes it. Claude reads and writes files under a `/memories` directory, and the developer implements the storage backend behind that directory. In the coaching app, Claude writes the knee note to `/memories` on Sunday, the app's backend keeps it, and Claude reads it back in Wednesday's session.